**Q: I assume Zoom's Dashboards API has write or update scopes as well, plus a plain version with no suffix. Correct?**

Not according to the granular OAuth scopes reference in the partner-built Zoom plugin (Anthropic's knowledge-work-plugins repository), which maps Zoom API endpoints to the scopes they need. Every Zoom Account Dashboards endpoint in that file has a read scope shaped like `dashboard:read:<resource>`, and each endpoint appears twice: once with the `:admin` suffix and once with `:master`. The table contains no write, update or delete dashboard scopes, and it contains no dashboard scope without a suffix. Get meeting details shows the pattern:

```
dashboard:read:meeting:admin
dashboard:read:meeting:master
```